The MCP Agents Interest Group, the Model Context Protocol (MCP) community group that works on interoperability for agent-backed systems, uses the Discord channel `#agents-wg`. Its group repository on GitHub is modelcontextprotocol/agents-wg, at https://github.com/modelcontextprotocol/agents-wg. The group was first chartered as the Agents WG, and both names contain `agents-wg` even though its type is Interest Group.